Lower values of effort, the Claude API parameter that balances thoroughness against token efficiency, change how an agent's run looks. Expect tool calls to be fewer in number and more consolidated. Expect less preamble, and expect confirmations to be terser. The value goes in the request like this, on models that support the parameter:

```
output_config: {effort: ...}
```